A software engineer new to a biology team has clusters labeled only 0, 1, 2 and so on. She wants to know which genes would tell her which are T cells, B cells or monocytes.

For CITE-seq data, which pairs RNA with surface protein measurements, the totalVI reference in the scvi-tools skill of Anthropic's Bio-Research plugin annotates cell types with both RNA and protein markers. Its RNA marker list is:

```python
rna_markers = {
    'T cells': ['CD3D', 'CD3E'],
    'CD4 T': ['CD4'],
    'CD8 T': ['CD8A', 'CD8B'],
    'B cells': ['CD19', 'MS4A1'],
    'Monocytes': ['CD14', 'LYZ']
}
```

CD3D and CD3E mark T cells, CD4 marks CD4 T cells, and CD8A and CD8B mark CD8 T cells. B cells are identified by CD19 and MS4A1, monocytes by CD14 and LYZ. These genes are one half of the evidence, and denoised protein expression is checked as well.